From a server's tool list to a printed final answer takes three statements in the Anthropic TypeScript SDK, given a Model Context Protocol (MCP) client, `mcpClient`, that is already connected. Fetch the tools, await the run, and log the content of the final message. Passing inputs to tools and results back to the model (`claude-opus-5-6` here) is handled by the beta method `anthropic.beta.messages.toolRunner()`. Its `tools` value comes from the beta helper `mcpTools()`, which receives both the list and the client.

```typescript
import { mcpTools } from "@anthropic-ai/sdk/helpers/beta/mcp";

const anthropic = new Anthropic();

const { tools } = await mcpClient.listTools();
const finalMessage = await anthropic.beta.messages.toolRunner({
  model: "claude-opus-5-6",
  max_tokens: 1024,
  messages: [{ role: "user", content: "Use the available tools" }],
  tools: mcpTools(tools, mcpClient)
});
console.log(finalMessage.content);
```